**Where the tools go, and how to read the result, in C# tool use**

A C# service that wants Claude's finished answer after all tool calls needs three details of the Anthropic SDK's beta tool runner. The tool list is passed after the `MessageCreateParams` object, as the second argument of `client.Beta.Messages.ToolRunner`. Text comes out of each content block through `block.TryPickText(out var textBlock)`. The call that skips intermediate messages and returns the last one is `RunUntilDoneAsync()`. This sample assumes an existing `getWeatherTool`.

```csharp
var client = new AnthropicClient();
var runner = client.Beta.Messages.ToolRunner(
    new MessageCreateParams
    {
        Model = Model.ClaudeOpus5_6,
        MaxTokens = 1024,
        Messages = [new BetaUserMessageParam { Content = "How warm is it in Madrid?" }],
    },
    [getWeatherTool]
);

var finalMessage = await runner.RunUntilDoneAsync();
foreach (var block in finalMessage.Content)
{
    if (block.TryPickText(out var textBlock))
    {
        Console.WriteLine(textBlock.Text);
    }
}
```